One invalid entry in an organization's Claude Code policy file doesn't cancel the whole policy. Provided the document is valid JSON and parses, Claude Code keeps the rest of what the administrator set. The file that follows this rule is the managed settings file, `managed-settings.json`. An unparseable file is the separate and more severe case, because Claude Code then won't start and reports the file by name in its error.